The `CMA_SANDBOX_MAX_IDLE` value, plus 1 minute, is the pause to take before you stop sandboxes for a Docker Compose upgrade of self-hosted Claude Managed Agents. Take the value from the old `.env`. The pause lets idle sandboxes save their memory store files. If you kept the default setting, the total wait comes to 2 minutes.